An investor research tool strips the text out of annual report PDFs and sends that text to Claude. Users complain that questions about charts go unanswered, because the extraction step throws the figures away.

PDF support in the Claude API removes the need for that step. Claude analyzes both the text and the visual content within a PDF, so charts reach it along with the paragraphs. The feature arrived on November 1, 2024 for the new Claude Sonnet 3.5 and expanded to all Claude Sonnet 3.5 models on November 13, 2024. It has needed no beta header since December 17, 2024. The developer sends the PDF itself in a Messages API request, either base64-encoded or, since February 27, 2025, referenced directly by URL.